**Bold step headings in an Agent Skill workflow**

Bold step headings, such as `**Step 3: Validate mapping**`, split a workflow in an Agent Skill's `SKILL.md` instruction file into an ordered series of actions, each followed by its own directions. In Anthropic's example workflows they come after the checklist, a short list of all the steps that Claude copies and ticks off. Complex operations should be written this way because clear, sequential steps stop Claude from passing over critical validation.

```markdown
**Step 3: Validate mapping**

Run: `python scripts/validate_fields.py fields.json`

Fix any validation errors before continuing.
```